**Our account notes say "Legacy ZDR," and a newer doc mentions EFS as ZDR too. Why two kinds?**

The kind of safety checking sets them apart. Legacy ZDR is Zero Data Retention with real-time safeguards and no automated safety monitoring. Once the Claude API returns a response, Anthropic doesn't store the prompt or the response, except where needed to comply with law or combat misuse.

Enterprise Frontier Safeguards (EFS), in beta, is Zero Data Retention for eligible organizations that use Claude's most capable models, and it does include automated safety monitoring. That term means automated systems that look for patterns of misuse across many requests. With EFS, those systems analyze data stored in your own cloud account, and your team reviews any findings.